`effective.list` followed by `set` is the order of calls for a temporary incident raise with the Spend Limits API in the Python SDK (Claude Enterprise only; both methods are under `client.beta`). The first call reads the member's current monthly cap, which you record for the rollback. The second writes the higher amount, a string in minor units such as cents.

```python
client = anthropic.Anthropic()

for effective_limit in client.beta.organization.spend_limits.effective.list(
    user_ids=["user_01AbCdEfGh"], period=["monthly"]
):
    print(effective_limit.amount)  # record for the rollback

client.beta.organization.spend_limits.set(
    scope={"type": "user", "user_id": "user_01AbCdEfGh"},
    amount="500000",
    period="monthly",
)
```